A platform engineer reviews a colleague's server and finds that whatever a user types as a file name is spliced straight into a template and used to pull in that file. Nothing checks the value going in or the message coming out. The Model Context Protocol (MCP), version 2026-07-28, sets a firm security rule for prompts, the message templates that servers expose to clients.

Implementations MUST carefully validate all prompt inputs and outputs. The purpose is to prevent two kinds of harm: injection attacks and unauthorized access to resources. The word is MUST, which makes this a requirement rather than a suggestion, and it covers both directions. For this server, the engineer asks for checks on the arguments that arrive with `prompts/get`, and for checks on the messages returned, including any resource those messages embed or link to.